An operator who runs an LLM gateway for Claude Code traffic and wants extra request headers to arrive there has to opt in first. The switch is `CLAUDE_CODE_GATEWAY_HINT_HEADERS=1`, and it came with version 2.1.273 of Claude Code, Anthropic's agentic coding tool. Opting in enables these five headers:

```
x-claude-code-request-class
x-claude-code-agent-type
x-claude-code-prev-tool-durations
x-claude-code-compaction
x-claude-code-context-compacted
```